**I kicked off `claude ultrareview`, went for coffee, and came back to "No answer in time." Did the review run at all?**

No review started. In a folder you haven't trusted, Claude Code's `claude ultrareview` asks `Trust <folder>? [y/N]` and waits 5 minutes. If that time passes unanswered, it prints `No answer in time.` followed by `Error: Workspace not trusted` and exits with code 1.

Declining has a similar result with a different message. Answering `n` or just pressing Enter produces `Ultrareview did not start: <folder> is not trusted`, again with no review and exit code 1.

For either outcome, run `claude ultrareview` again and respond to the question. Answer `y` to trust the folder and start the review.